The `:left`, `:right` and `:chat` scripts in the `package.json` of the Claude Customer Support Agent quickstart each select a layout. `npm run dev:left` and `npm run build:left` include only the left sidebar. `npm run dev:right` and `npm run build:right` include only the right sidebar. `npm run dev:chat` and `npm run build:chat` give just the chat area with no sidebars. Each script sets the appropriate environment variables before it runs or builds the app.

```bash
npm run dev:left
npm run build:right
```